Priya builds the website for a regional bakery chain and is tired of confirming step after step while Claude Code fixes her stylesheets and runs builds. A colleague told her to switch approvals off entirely, but she dislikes the idea of nothing checking an action before it happens.

Auto mode in Claude Code suits her. It is a permission mode in which a classifier reviews actions before they run, so she sees fewer prompts while safety checks stay on.

Her colleague's suggestion was the `--dangerously-skip-permissions` flag, which is meant for unattended operation, for example in a dev container running as a non-root user. That flag removes the opportunity to review tool calls before they run. Since Priya wants fewer interruptions without disabling safety checks, auto mode is the alternative to choose over the flag.